**The `session.status_idled` webhook and async tools**

The `session.status_idled` webhook tells a Claude Managed Agents client that a session has gone idle. With async tools, the setting that lets an agent keep working while its tool calls run, this webhook might never fire for a call that is waiting on the client, since the session stays `running` while other work can continue. A client built on webhooks therefore needs a second channel: it keeps an event stream open, or it also lists the events of sessions whose status is `running`.